**Turning off single features of Claude's Office add-ins**

An admin who wants to switch off particular features in Claude for Excel, PowerPoint, Word, or Outlook has two delivery options. One list for the whole organization goes in the manifest as a comma-separated parameter. Different lists for different users come from a bootstrap endpoint, which returns them as a JSON array. Each entry is a slug naming one feature, and an older deployment skips unknown entries, so listing a newer version's slug does no harm. The Claude for M365 key that carries these lists is `disabled_features`.